**No string-only shortcut for `ClaudeModel`**

*Is there an initializer that takes only an ID string and works out the rest? My installed package version lacks a constant for the model I want.*

No, and the omission is deliberate: Claude for Foundation Models (the beta Swift package for Apple's Foundation Models framework, OS 27 releases) never guesses what a model accepts. A wrong guess could send a field the model rejects, which is a hard error. Constants such as `.sonnet5` already hold the right capabilities. For any ID that isn't compiled in, you spell them out:

```swift
let model = ClaudeModel(
  id: "claude-experimental-x",
  capabilities: .init(samplingParams: false, effortLevels: [.low, .high])
)
ClaudeLanguageModel(name: model, auth: auth)
```

Here `auth` stands for your credential setting, and the declaration says that the model takes no sampling parameters and accepts `low` and `high` effort.